`storage-optimizer` is a skill included in Solidity Workbench, a Claude marketplace plugin for coding agents. The plugin's listing says that the skill reduces the storage a Solidity contract pays for. One method is packing the fields of a struct, a record made of several fields, into fewer 256-bit slots. Where exact packing is not enough, the skill quantizes `uint256` values, which are 256-bit unsigned integers, using `uint-quantization-lib`.